How do you give a lead agent a closed team, with only the agents you named and no inline ones? In Claude Managed Agents (beta), list the permitted agents under `predefined_agents` and set `inline_agents` to `{"type": "disabled"}`, doing so in the `subagents` block and again in the `workflows` block. Both blocks belong to the `multiagent_20261001` config. In this Python SDK call, `reviewer` and `test_writer` are existing agents, and `lead_prompt` and `lead_tools` are your own values.

```python
lead = client.beta.agents.create(
    name="Engineering lead",
    description="Plans and makes code changes and integrates specialist reports.",
    model="claude-opus-5-6",
    system=lead_prompt,
    tools=lead_tools,
    multiagent={"type": "multiagent_20261001",
                "subagents": {"type": "enabled", "predefined_agents": [reviewer.id, test_writer.id, {"type": "self"}],
                              "inline_agents": {"type": "disabled"}},
                "workflows": {"type": "enabled", "predefined_agents": [reviewer.id],
                              "inline_agents": {"type": "disabled"}}},
)
```